**Does Claude Tag put my Salesforce credential inside the sandbox when it makes calls?**

No, the credential is added outside the sandbox. For the Claude Tag Salesforce connector, a component called the Agent Proxy handles this step: it injects the Salesforce credential at the network boundary.

The credential in question is Claude's own and not a person's. It comes from the connected app (or External Client App) you created in Salesforce with the OAuth 2.0 client credentials flow enabled, whose Consumer Key and Consumer Secret you entered as the Client ID and Client secret in the connect form. Calls made with it land in Salesforce under the app's dedicated integration user.